**The ask decision for a custom tool call**

Ask is a permission decision that the server can return for a call to a Managed Agents custom tool, configured under `tools.custom` in the Anthropic Terraform provider's `anthropic_beta_agent` resource. On ask, the client first answers with `user.tool_confirmation`, naming the id of the call's `agent.custom_tool_use` event. If the client allowed the call, it then runs the tool and sends `user.custom_tool_result` for the same id.